**Q: I always open the `/effort` slider to change effort in Claude Code. Isn't there a quicker way to nudge it up or down a notch?**

There is. Two actions in the `Chat` keybinding context, Claude Code's main chat input area, step the effort level from the keyboard.

`chat:increaseEffort` moves to the next higher effort level. Its default shortcuts are Shift+Up, Ctrl+X =, and Ctrl+X Ctrl+=.

`chat:decreaseEffort` moves to the next lower effort level. Its default shortcuts are Shift+Down, Ctrl+X -, Ctrl+X Ctrl+-, and Ctrl+X Ctrl+_.

Each action moves one level, and the change applies to the current session. The same action names can be mapped to other keystrokes in a `Chat` block of `~/.claude/keybindings.json`.